A supplier sends Fatima, a construction estimator, a password-protected workbook. She opens it in Excel, and the Claude pane says "Can't verify this document". She doesn't recall the file carrying any restricted tag.

The message comes from sensitivity label blocking, which lets an organization on an Enterprise plan choose Microsoft Purview sensitivity labels that Claude does not work with. In Claude for Excel, PowerPoint, and Word, "Can't verify this document" means Claude cannot read the document's label, for example because the document is password-protected. A document with a blocked label shows a different message, "Claude is unavailable for this document".

Fatima should select "Try again" if the screen has that option. If she is working on the web, she should open the document in the desktop app. Otherwise, she can use a different document or ask her admin.